**`/plugin disable <plugin>` for a memory-hungry language server**

`/plugin disable <plugin>` turns off a Claude Code plugin and is typed inside a session.

```text
/plugin disable <plugin>
```

Use it on a code intelligence plugin when the language server it connects to takes too much memory. Servers such as `rust-analyzer` and `pyright` index the whole project. With the plugin disabled, rely on Claude's built-in search tools instead.